**Q: I like to know what a tool loads before it touches my files. When I run `investigation-add` from the Employment Counsel plugin, what is Claude told to do first?**

The skill's instructions, in Anthropic's anthropics/claude-for-legal repository, open with two steps. First, Claude is told to load the plugin's configuration file:

```
~/.claude/plugins/config/claude-for-legal/employment-legal/CLAUDE.md
```

That is where the employment-legal plugin stores your configuration, and it survives plugin updates.

Second, Claude is told to load the `internal-investigation` reference skill and run its Mode 2, which is labeled "Add data." So the configuration comes first, and the work of adding your documents, interview notes or observations to the open investigation log follows through Mode 2 of that reference skill.